**Q: Pausing a campaign only stops spending, so I assume the ad-manager skill can do it without checking with me?**

It is told to check first. The Change Playbook of the ad-manager skill in Anthropic's small-business plugin does call pausing the safest change and the one owners most want, but it still puts pausing behind an approval gate, meaning the owner's explicit yes, because a pause stops lead flow. There is an extra safeguard for one case. The playbook tells Claude never to pause the only campaign producing results, even if that campaign looks expensive, without saying plainly that it is the only one working. You would hear that warning before anything is paused.